**Q: The top row of my Claude Code Receipts report says "Research & investigation (no project)", and it's larger than any of my repos. That has to be a bug, doesn't it?**

A: It isn't a bug. In the by-project part of a report from the Receipts plugin, that label collects sessions that touched no files at all, such as web searches, chat tools and dashboards. The Receipts README says that for a lot of people this is the biggest row, so your result is a common one. Work done outside a repo is handled differently: it is named for its directory. Only sessions with no files touched go into "Research & investigation (no project)".